**Q: How do I keep Opus 5.5 on high effort in Claude Code without bumping up every other model too?**

Give Opus 5.5 its own entry in `modelSettings`, the settings key that saves an effort level per model:

```json
{
  "modelSettings": {
    "claude-opus-5-5": {
      "effortLevel": "high"
    }
  }
}
```

With this in `settings.json`, Opus 5.5 stays at `high`, and other models go on using their own saved or default levels. The key works in user, project, local, and managed settings files. It isn't an absolute lock: a higher-precedence settings file that sets an effort level for the model outranks it, as an `effortLevel` in managed settings outranks user settings, and the `--effort` flag can override a saved level.